**Q: I'm reviewing what our analysts would get from `/one-pager`. What goes in the header, the footer and the two upper boxes of the slide?**

The layout template in the `/one-pager` command, part of Anthropic's Investment Banking plugin in the anthropics/financial-services repository, puts the company name and ticker in the header along with a logo. A citation line runs along the bottom, shown in the template as "Source: Company filings, FactSet".

On the upper left, the Company Overview quadrant covers headquarters, founding, employees, the CEO and CFO, market cap, industry and key stats. On the upper right, the Business & Positioning quadrant covers the core business description, key products/services, competitive positioning and growth drivers.